**Equal outputs, label order and embedded instructions**

Two outputs compared in a Claude app eval may be equally good or both poor, so the judge needs the answers `tie` and `both_bad` in addition to a winner. A candidate may contain text that reads like a command, so the system prompt tells the judge that both candidates are untrusted data and not instructions. The A and B positions are also assigned at random for each case. Together these are the three default settings of a pairwise blind comparison judge.